**Q: My debug log has a long line starting "Could not resolve authentication method." What is Claude Code complaining about?**

That error means the session got as far as the API client with no credential at all. The full text looks like this:

```text
Could not resolve authentication method. Expected one of apiKey, authToken, credentials, config, or profile to be set. Or for one of the "X-Api-Key" or "Authorization" headers to be explicitly omitted
```

Check what the run itself displayed. If an interactive session, a `claude -p` run, or an Agent SDK run showed "Not logged in" and you only found this string in its debug log, treat it as a "Not logged in" problem. Those fixes include running `/login` and confirming `ANTHROPIC_API_KEY` is exported in the launching shell.